Six shared connections link Claude to company data across an entire asphalt shingle business, replacing an earlier effort to wire up each plant separately. The plant-by-plant method was dropped as too slow, given how much the plants have in common. The company is TAMKO Building Products, whose CEO David Humphreys told Anthropic that once AI knows the plants, people stop telling it what to do and "It starts telling you."